**Q: I've built API integrations for years and want Claude to call my own functions. How deep does the Vertex AI course on Claude Academy go on that?**

Look at "Tool use with Claude", a module of the Claude Academy course "Claude with Google Cloud's Vertex AI". After an introduction and a project overview, it covers tool functions, tool schemas, handling message blocks and sending tool results. Next come multi-turn conversations with tools, implementing multiple turns and using multiple tools. The later lessons address particular tools and uses: the batch tool, tools for structured data, the text edit tool and the web search tool. A quiz on tool use with Claude closes the module.